A hotel chain's trip-concierge service already reaches Claude through Amazon Bedrock's `bedrock-runtime`. Guest chats run for days, and the engineers want early messages condensed with the newest requests preserved exactly. They are unsure whether that works there and where the beta opt-in belongs.

Keep-tail compaction, which summarizes older turns and sends the recent ones after the summary word for word, is in beta on `bedrock-runtime`. It is available through the InvokeModel API, and the beta `compact-2026-09-04` is placed in the request body. Both the compaction request and the continuing request need it. Claude Sonnet 5.6 and Claude Opus 5.6 are among the supported models there.

Should the chain change providers, the feature also has beta status on the Claude API, Amazon Bedrock, Claude Platform on AWS, Claude Models on Google Cloud (Google managed) and Microsoft Foundry. The supported models vary by platform.